**When Claude Code ignores the list of allowed organizations**

An admin adds an organization's ID to `allowedAdminConsoleOrgUUIDs` so that developers can keep an API key on a computer that follows the Enterprise Admin Console, but Claude Code 2.1.336 or later still disregards the list. One cause is another entry left in the same managed settings. That entry is `forceLoginOrgUUID`: the list has no effect for as long as it stays, so it must be deleted.